A junior engineer named Tomás is wrapping an HTTP call in a helper function for his Claude Enterprise organization. He has sketched three arguments (group name, organization name and group ID) and wonders which of them the request actually needs to find a group.

For the Claude API's Get RBAC Group endpoint, the URL takes exactly one path parameter. It is called `rbac_group_id`, it is a string, and it holds the ID of the RBAC Group to retrieve. A path parameter is a value written into the URL itself, so the helper only has to fill in the last segment:

```
GET /v1/organizations/rbac_groups/{rbac_group_id}
```

Tomás can drop the two name arguments and pass an ID such as `rbac_group_012rppKaSVsmTo6NqRDXQXNF`. The endpoint works for Claude Enterprise organizations only.